How do you alter one tracing setting on an Anthropic Python SDK client without retyping everything it was constructed with? Read the current OpenTelemetry configuration off the client and build on it. Here the tracer provider and content mode chosen at construction are kept while a conversation ID is added:

```python
client = Anthropic(
    open_telemetry={"tracer_provider": provider, "traces": {"content_mode": "content"}}
)
updated = {**client.open_telemetry, "conversation_id": "conv_42"}
```

`provider` is an OpenTelemetry `TracerProvider`. The attribute that makes the existing settings available for `**` unpacking is `client.open_telemetry`.